Every time Rafael uploads his hardware store's inventory list to an AI tool, he gets a long response and no way to tell whether it is any good. He never decided what he was looking for.

Claude Academy's AI Fluency for Small Businesses course recommends writing a brief before opening AI. It takes a few minutes and answers three questions:

- **What are you trying to accomplish?** Be specific.
- **What do you already know or suspect from the data?** Note 2–3 observations or patterns you have already noticed.
- **What would a useful output look like?** It could be a summary, specific trends, or a list of anomalies.

Rafael writes that he wants to know which items sit unsold, notes that garden tools and paint seem slow, and asks for a list of anomalies. The clearer the brief, the easier it is to evaluate what comes back.